**Five mistaken beliefs about Claude Managed Agents in Go**

Each belief below concerns the beta Managed Agents calls in the Anthropic Go SDK.

**"A session can be started on its own."** It cannot, because a session refers to an agent. `client.Beta.Agents.New` comes first and produces a reusable, versioned object holding the name, model, system prompt and tools. `client.Beta.Sessions.New` follows. A session can override the model, system prompt or tools for itself alone through the `agent_with_overrides` form of `agent`, but the agent still has to exist.

**"The `auto` permission policy means calls never stop."** Under `auto`, available from Go SDK 1.72.0, a tool call can pause and wait for approval. The application's event loop, which streams the session's events, supplies the answer.

**"Approving every pause keeps a background job moving."** A blanket `allow` for all paused calls is never acceptable. When a run has no one watching it, the correct reply to a pause is `deny`.

**"A general-purpose agent should have web access in case it needs it."** General-purpose and open-ended jobs keep `web_fetch` and `web_search` off, and the user is told how to switch them on. Set `enabled` to true only when the job, as described, needs the web.

**"Async tools are enabled while creating the agent."** The switch shown for them is the `AsyncTools` field of `anthropic.BetaSessionNewParams`, filled in when the session is created:

```go
AsyncTools: anthropic.BetaManagedAgentsSessionAsyncToolsParamsUnion{
    OfEnabled: &anthropic.BetaManagedAgentsSessionAsyncToolsEnabledParams{},
},
```